After hearing that a sister team saved money by making Claude Opus 5 work less hard, the owner of a dry-cleaning chain's Claude Sonnet 5 chat agent wants to copy the setting without testing.

The effort level on the Claude API trades intelligence for cost, and the payoff depends on the starting point. In Anthropic's `hillclimb` searches (a Claude API skill command) on tau2-bench retail on September 6, 2026, `low` effort was kept for Claude Opus 5. The second search began from Claude Sonnet 5 at default effort with caching on, at 79.5% and $0.062 USD per task. There, `low` scored 77.2%, under the 78.9% floor. It, two prompt edits, and both together saved 10% to 14%, short of the 15% cost gate.

That search kept no change after about 19 evaluation runs and $120 USD. The owner should test `low` on his own tasks first.